**Q: I'm setting up issue triage with Claude Code Action. I assume the example workflow pastes the issue's title and body into the prompt so Claude has them up front. Is that how it works?**

No. The issue triage example in the Claude Code Action solutions guide (docs/solutions.md) keeps that text out of the prompt. The only context values it passes are the repository and the issue number:

```yaml
prompt: |
  REPO: ${{ github.repository }}
  ISSUE NUMBER: ${{ github.event.issue.number }}
```

The prompt's instructions then tell Claude to read the new issue itself with `./scripts/gh.sh issue view`, a helper script kept in your repository. The guide states the reason: the prompt only has the number because anyone who can open an issue controls its title and body.